**`/dataviz` skill**

`/dataviz` is a skill that Claude Code added in version 2.1.198, released on July 1, 2026. It provided design guidance for charts and dashboards, and it came with a color-palette validator that can be run. The skill is invoked by its slash command:

```
/dataviz
```